A hospital NLP developer already holds results from another clinical text tool and wants new extractions to line up with them. The README for clinical-note-extract, a skill in Anthropic's experimental Claude for Healthcare plugin, speaks to this when it names the two things its rules contribute. The first is assertion-axis normalization: findings are expressed on the ConText model's three axes of `presence`, `temporality` and `experiencer`. According to the README, cTAKES, MedSpaCy, Comprehend Medical and Google Healthcare NLP all emit this three-axis model, so the skill's output joins with theirs. The second is procedural enforcement: one-note refusal (concatenated notes are rejected), span citations, and parametric-leak suppression, such as not emitting a drug class the note doesn't state. The README calls this the stable pattern in an evaluation reported from a single run.